**Q: I've got a local MCP server working nicely. My plan is to pack it as an `.mcpb` and submit that to the directory so people can find it. Is that still the route?**

Not anymore. Desktop extension listings in the directory are deprecated, and the directory no longer accepts MCPB submissions. Packaging a local server as an MCP Bundle (MCPB, the `.mcpb` file that Claude Desktop installs in one click) suits internal use or private distribution, where users install the file themselves.

For a directory listing you have two paths. You can build a remote MCP server, which reaches people on every surface, or you can keep the server local and include it in a plugin. The plugin is the way to distribute a local MCP server through the directory.